A market research startup has a button labeled "Analyze all reviews." The developer wants it to launch a large parallel job across many agents, and she keeps searching for the endpoint that kicks the job off.

That endpoint doesn't exist. With dynamic workflows in Claude Managed Agents (beta), a run is a job in which many agents follow a workflow, and no API call starts one. The developer describes the work in a `user.message` sent to the session. The agent then writes the workflow and decides whether to start a run.

Her button should therefore send a `user.message` that describes the reviews to analyze. The message can also ask for a run directly, for example: "Start a workflow run to analyze all of these reviews." The agent needs `workflows` enabled in its `multiagent_20261001` block, plus a `system` prompt line saying when a run is called for.